Adaeze leads a five-engineer team building a mobile banking prototype for a hackathon series. She has three kinds of instructions for her AI assistant tangled together in one document: rules the whole team must follow, reminders that matter only to her on this project, and habits she wants applied to everything she works on.

Claude Code lets her separate them, because it supports multiple CLAUDE.md files. A CLAUDE.md file holds project details and is automatically included as context in conversations. There are three scopes:

- **Project** is shared between all engineers working on the project, so the team's rules go here.
- **Local** holds personal notes that aren't checked into git, which suits her own reminders for this project.
- **User** is used across all of her projects, which fits her general habits.

Each instruction goes in the scope matching who needs it.